Victor, a field inspector, signed in to Claude on a loaner laptop last week and has since returned it. He wants to end that sign-in from his desk and, while he is at it, confirm what his account is allowed to do.

Both tasks belong to the Claude for Government account pages, which are in the web portal. In a browser, Victor opens his agency's Claude for Government address followed by `/gateway` and signs in.

The **Account** page shows who he is and what access he has. The **Sessions** page lists every place where he is signed in. To end the sign-in from the loaner laptop, he finds its row and selects **Sign out** there. If the access shown isn't what he expected, his organization's owner is the person to ask.